Managers at an engineering consultancy review asks for a higher Claude budget on an internal approvals page. They want to see what the person is allowed today and how much they have used, and the developer expects to need a second lookup for every row.

Usually she does not. In the Spend Limits API, available to Claude Enterprise organizations only, such an ask is a spend limit increase request, listed by `GET /v1/organizations/spend_limit_increase_requests`. A request in `pending` status normally carries a live `spend_summary` with the member's current effective spend limit (the limit that actually applies) and period-to-date spend, ready for the admin who is deciding.

The page must still handle `null`. A `pending` request has a `null` summary if it could not be computed, and `approved` and `denied` requests have `spend_summary` set to `null`, so her history view omits those columns.